A research technician is preparing a fresh Python notebook for a colleague who will analyze paired gene and surface protein measurements tomorrow. He needs to know which libraries to have ready and how they are usually imported.

The totalVI workflow for CITE-seq data (RNA plus surface proteins) in the scvi-tools skill of Anthropic's Bio-Research plugin lists five packages as prerequisites: `scvi`, `scanpy` imported as `sc`, `mudata` imported as `md`, `numpy` and `pandas`. The reference `citeseq_totalvi.md` opens with this block, which also prints the installed scvi-tools version:

```python
import scvi
import scanpy as sc
import mudata as md
import numpy as np
import pandas as pd

print(f"scvi-tools version: {scvi.__version__}")
```

Later steps rely on these aliases, for example `sc.read_10x_h5` for Cell Ranger output, `md.read_h5mu` for MuData files and `scvi.model.TOTALVI` for the model.